A `Deny` statement covering three batch actions blocks batch processing on Claude Platform on AWS. It uses `"Resource": "*"` and lists `CreateBatchInference`, `GetBatchInference` and `ListBatchInferences` in the `aws-external-anthropic` namespace. `GetBatchInference` authorizes the batch metadata route and also the batch results route, so denying it closes both reads.

```json
{
  "Effect": "Deny",
  "Action": [
    "aws-external-anthropic:CreateBatchInference",
    "aws-external-anthropic:GetBatchInference",
    "aws-external-anthropic:ListBatchInferences"
  ],
  "Resource": "*"
}
```